**Why am I seeing 5-minute cache writes I never asked for?**

*Puzzled here. All my Claude API cache markers use `"ttl": "1h"`, yet responses show a nonzero `ephemeral_5m_input_tokens`. The only other thing in the request is web search. Is my TTL being ignored?*

Web search is the likely explanation. It is a server tool, and server tool results are cached automatically. When you use such tools, 5-minute prompt cache writes can show up in usage even though you didn't request them.

The field you noticed lives in the `cache_creation` object under `usage` and counts tokens written with the 5-minute lifetime. Writes with the 1-hour lifetime are listed separately as `ephemeral_1h_input_tokens`, so check that field for your own 1-hour entries. Both values are included in `cache_creation_input_tokens`.